**What is "ACME Travel" in Anthropic's commerce-agents repo? Is it a real booking site?**

It is a demo, with a made-up company and mock data. ACME Travel lives in the `examples/travel/` folder of the GitHub repository anthropics/commerce-agents and is one of four vertical examples there, next to retail, telecom and entertainment. The example runs both of the repository's agents, the shopping agent that serves travelers and the merchant agent that serves the supplier, over a single catalog. That catalog holds stays, flights and experiences, and it is date-bound, so a travel date affects what is available. Two mock backends load the JSON fixtures that supply the data.